**Q: Apart from the 24-hour limit, can anything on the session side make a script miss a long MCP Task's result?**

Reauthentication can. In Claude Managed Agents (beta, async tools), if the session requires reauthentication before the MCP Task ends, the session goes idle with an error and the script doesn't get the result. When that happens depends on the platform:

- **Claude Platform on AWS:** 6 hours after the last user event. Send a `user.message` before then. That message doesn't reauthenticate a subagent's thread, so run long tasks on the primary thread.
- **First-party Claude Managed Agents:** it can occur once a session is several days old. Start long MCP Tasks in a new session.